**Which container mounts what**

A Kubernetes pod that authenticates to the Claude API with a SPIRE token splits the work between two containers. The token-fetching container gets the host's SPIRE Agent socket. Each container mounts the same volume at `/var/run/secrets/anthropic.com`. The application container alone receives the environment variable:

```text
ANTHROPIC_IDENTITY_TOKEN_FILE=/var/run/secrets/anthropic.com/token
```

The shared volume is an `emptyDir` with `medium: Memory`, chosen so that the bearer JWT-SVID (the signed JWT used in Workload Identity Federation) is never stored on the node's disk. The token-fetching container is a spiffe-helper sidecar.